The three tool buckets of the Claude API are separated by where the code runs, which is the primary way that tools differ. User-defined tools are client-executed, meaning that the application runs them. Anthropic-schema tools are client-executed too, although Anthropic publishes their schemas. Server-executed tools are run by Anthropic. Every tool belongs to one of the three, and its bucket determines what the application is responsible for.